`injection_location` changes apply to live sessions in Claude Managed Agents. The field sets whether the secret of an `environment_variable` vault credential is substituted into request headers, request bodies or both. After you update it, a session that is already running picks up the new setting on its next operation. For example, this update disables body substitution from that operation onward and leaves `header` unchanged:

```json
{ "injection_location": { "body": false } }
```